**Q: Claude works fine in Excel, PowerPoint, and Word over our company's connection but fails in Outlook. It's the same connection, so shouldn't the same models work?**

Not necessarily. Claude for Outlook supports fewer models than Claude for Excel, PowerPoint, and Word. It needs a Claude Opus model at version 4.7 or later, or a Claude Sonnet model at version 5 or later. Only those two families count, so a newer model in another family doesn't meet the requirement.

A third-party connection (an LLM gateway, Bedrock direct, Vertex AI direct, or Foundry direct) can therefore work in the other three apps and fail in Outlook. The symptoms are failing messages, a missing model menu at the bottom of the chat pane, or both.